**The `sources` object in the Update Slack Channel response**

`sources` is an object in the example response of Update Slack Channel, the beta Claude API endpoint for a Slack channel's Claude Tag settings. It has one entry per setting: `enabled`, `environment_id`, `guest_policy`, `instructions`, `model` and `reply_mode`. Five entries are single objects of this shape:

```json
{
  "slack_channel_id": "slack_channel_id",
  "type": "slack_channel"
}
```

The exception is `sources.instructions`, which is an array of such objects.